**Q: Overdue vs grace vs lapsed in the claude-for-legal IP portfolio skill: what's the difference?**

They are three of the six deadline statuses that the `/ip-legal:portfolio` skill in Anthropic's IP Counsel plugin defines for entries in an asset's `next_deadlines` list:

- `upcoming` means the deadline is more than 90 days out.
- `due_soon` means it is due within 90 days and not yet filed.
- `overdue` means the primary due date has passed and the item is within the grace window, if there is one.
- `grace` is an explicit flag that the item is in the grace period, which carries a surcharge.
- `lapsed` means grace has passed with no action, and the asset is effectively lost unless it can be revived.
- `filed` means the action was completed this cycle.